**Naming a model, measuring it, and judging its fit: Claude Opus 5.6 as the example**

An application on Claude Platform depends on three pieces of knowledge about its model: the string that identifies it, the limits it operates under, and whether it suits the job.

*The identifier.* A model ID is the string that selects a model in a request. For Claude Opus 5.6 it is `claude-opus-5-6` on the Claude API, Microsoft Foundry, Claude Platform on AWS, and Claude Models on Google Cloud (both the Google managed and Anthropic managed offerings). On Amazon Bedrock (bedrock-runtime) it is `global.anthropic.claude-opus-5-6`. The rules behind these strings, including how aliases and pinned snapshots work, are laid out in "Model IDs and versioning" at https://platform.claude.com/docs/en/about-claude/models/model-ids-and-versions.

*The limits.* Claude Opus 5.6 has a 1M-token context window and a 128K-token maximum output on the synchronous Messages API. It takes text and images as input and produces text. A program does not have to carry such figures as constants, because the Models API lets code query a model's limits and capabilities. Its reference is at https://platform.claude.com/docs/en/api/models/list.

*The fit.* Limits alone may not separate the candidates. Claude Opus 5.6 and Claude Sonnet 5.6 share the same context window and maximum output, yet Opus 5.6 costs $4 input and $20 output per million tokens with moderate comparative latency, while Sonnet 5.6 costs $2 and $10 and is rated fast. The guide "Choosing the right model" explains how to weigh the three factors involved, which are capabilities, speed, and cost: https://platform.claude.com/docs/en/about-claude/models/choosing-a-model.